**Design note: rolling out an MCP tunnel on Kubernetes**

*Context.* A team wants Claude to reach private Model Context Protocol (MCP) servers using an MCP tunnel on Claude Platform, currently in research preview. The stack consists of cloudflared, which connects outbound to Cloudflare's network, and Anthropic's routing proxy.

*Deployment.* The team is new to tunnels, so it first runs the quickstart locally, a Docker Compose setup with a sample MCP server. Production uses the Anthropic Helm chart because the target is Kubernetes. Docker Compose would suit a lone VM.

*Setup authentication.* A Kubernetes cluster counts as an OIDC identity provider, as do cloud IAM and SPIFFE, so production uses programmatic access through Workload Identity Federation. Manual credentials cover the test phase, and they are also the choice where no OIDC provider exists.

*Secrets.* The tunnel token and the TLS private keys are handled as high-value. Stolen together, the token and any one key would let an attacker impersonate the proxy and read MCP request payloads.

*Team-owned work.* Beyond those secrets, the team renews the server certificate before it expires, sets up OAuth per MCP server, limits network access for the proxy and servers, follows the deployment guidance, and tells Anthropic about any suspected breach. Tunnel content and traffic are also its responsibility, along with third-party acceptable-use policies such as Cloudflare's.

*Anthropic-owned work.* Anthropic runs tunnel access control, validates the team's CA certificate before connecting to the proxy, and keeps Claude's requests limited to tunnels the organization owns.

*Visible to Cloudflare.* As subprocessor, Cloudflare cannot read payloads in either direction. It does see the cloudflared host's egress IP and fingerprint, timing and byte-volume of connections, and the `*.tunnel.anthropic.com` subdomain, under an Anthropic agreement that restricts its use.